**Q: People in our Slack channel forget to @ Claude. I thought it could never respond unless tagged. True?**

Not quite. Tagging is the basic way to get a reply from Claude Tag, the product that makes Claude a member of your Slack workspace, but Claude can also answer untagged messages in a channel. The condition is that you name the kinds of messages it should answer; those are the untagged messages it picks up. Separately, once Claude is working in a thread, it reads every reply there without a new tag, so teammates who add context or change direction inside that thread don't need to tag it again.